In-house legal departments have seven illustrative Claude use cases in Anthropic's guide "Claude for the legal industry." They are contract review and redlining against playbook; NDA (non-disclosure agreement) triage and counterparty paper review; privacy impact assessments and data subject requests; outside counsel billing review and matter management; marketing copy and product feature review; board materials preparation and corporate governance tasks; and regulatory monitoring and compliance updates.